**Troubleshooting: `401 Authentication failed` when a Google Cloud workload exchanges its token for Claude API access**

*Symptom.* A workload on Cloud Run, Cloud Functions, App Engine, Compute Engine or GKE uses Workload Identity Federation (WIF), which swaps a Google identity token for a Claude API access token at `POST /v1/oauth/token`. The exchange returns status `401`, an `authentication_error`, and the message `Authentication failed`.

*Find the reason.* That response is opaque and does not say what was wrong. The deny reason is listed on the authentication history page of the Claude Console, at `platform.claude.com/keys/workload-identity?tab=history`.

*Inspect the token.* From within the workload, fetch a token from the metadata server and print its claims:

```bash
curl -sS -H "Metadata-Flavor: Google" \
  "http://metadata.google.internal/computeMetadata/v1/instance/service-accounts/default/identity?audience=https://api.anthropic.com&format=full" \
 | jq -rR 'split(".")[1] | gsub("-";"+") | gsub("_";"/") | @base64d | fromjson'
```

Compare three fields:

| Claim | Expected value |
|---|---|
| `iss` | `https://accounts.google.com` |
| `aud` | `https://api.anthropic.com` |
| `email` | The address in the federation rule, which defines the tokens Anthropic accepts |

*Most likely Google-side cause.* An identity token without the `email` claim is the most frequent culprit on Google Cloud. The metadata server includes that claim when the request has `format=full`, as the command above does. If your application builds its own metadata URL, check that it carries the same parameter.

*Confirm the fix.* Run the exchange again. Success looks like an `access_token` whose prefix is `sk-ant-oat01-` and an `expires_in` value in seconds. The workload then presents that access token when it calls the Claude API.